A collector address given to an Anthropic telemetry destination has to satisfy several rules. Its scheme is `https`, it names a host by hostname instead of by IP address, and any explicit port is 443. Query strings, fragments, and embedded usernames and passwords are all disallowed, and the whole string fits within 2,048 characters. This base URL of the collector's OTLP/HTTP endpoint is the `endpoint_url` argument of the Anthropic Terraform provider's `anthropic_telemetry_destination` resource.

```terraform
endpoint_url = "https://gateway.example.com"
```